A help-desk technician at a logistics company gets a ticket from a dispatcher: the Claude app showed a short code and a Microsoft web address, and she is not sure what to do with them. The company runs Claude Desktop on 3P with the Azure AI Foundry provider.

This is the expected behavior when the managed-configuration key `inferenceFoundryAuthFlow` (available since version 1.19367.0) is set to `device-code`, which is also its default. In that flow, Claude Desktop shows a code, and the user enters it at microsoft.com/devicelogin to sign in with Entra ID.

The technician tells the dispatcher to open microsoft.com/devicelogin and type the code. He also checks the one requirement on the administrator's side: the Entra ID app registration used for Foundry must have **Allow public client flows** enabled for device-code sign-in.